**Meaning and causes of the thread terminated event**

`session.thread_status_terminated` tells a Claude Managed Agents (beta) client that a session thread, the working context of one agent in a multiagent session, has ended and accepts no further input. The event does not always point to a failure. Archiving a thread is one example cause and an unrecoverable error is another. An advisor thread reaches the same state once its consultation is over. The event surfaces on the primary thread at `/v1/sessions/{session_id}/events/stream`.